Lukas is writing a small Model Context Protocol (MCP) client for a travel app. He has a trace identifier for each weather lookup but cannot tell where in the message it belongs: at the top level, or among the tool's inputs.

The non-normative example in MCP proposal SEP-414 (created 2025-04-25) shows neither. OpenTelemetry trace context goes in `_meta` inside `params` of the `tools/call` request, alongside `name` and `arguments`:

```json
{
  "jsonrpc": "2.0",
  "id": 2,
  "method": "tools/call",
  "params": {
    "name": "get_weather",
    "arguments": {
      "location": "New York"
    },
    "_meta": {
      "traceparent": "00-0af7651916cd43dd8448eb211c80319c-00f067aa0ba902b7-01"
    }
  }
}
```

The `traceparent` value uses the W3C Trace Context format, and the key carries no prefix. Because the example is illustrative, Lukas should take binding requirements from the current MCP specification.